**Incident review: a context meter that failed, then read low**

*Background.* A chat app on the Claude API, using `claude-opus-5-6`, shows a meter of conversation size, fed by token counting. The model has preserved thinking, so thinking blocks in the history face the prefix check, which compares the content before each block with what was there when Claude produced it.

*First symptom.* After a release that changed the `tools` list partway through existing conversations, the meter went blank. The counting requests were returning a 400 error containing "The block is bound to a different conversation". The team had assumed that only Messages calls could fail this way, but Claude API token counting can return the error too.

*Mitigation.* Token counting accepts `prefix_mismatch_behavior` provided the header `anthropic-beta: thinking-binding-controls-2026-08-01` is sent. The team added the header and this setting to the counting requests:

```json
{
  "thinking": {
    "type": "adaptive",
    "block_binding": {
      "prefix_mismatch_behavior": "drop_block"
    }
  }
}
```

*Second symptom.* The meter returned, but its numbers did not cover the whole stored history. This is expected: thinking blocks that get dropped are left out of the count.

*Investigation.* An engineer looked for `input_transformations`, the array that reports each dropped block and its reason, and found none, since token counting on the Claude API never returns it. The team sent the conversation as a Messages request with the same header and setting, and that response listed `thinking_dropped` entries with the reason `prefix_binding_mismatch`.

*Follow-up.* The saved conversations still hold the change, so the setting is stored with them. The lasting fix is to make the app's code append-only.